**Q: Before I write my parser: the body of a Zoom Team Chat webhook is JSON with the event name at the top and the details nested underneath, correct?**

A: Correct. As shown in the Team Chat webhook guide of the Zoom plugin (a partner-built Claude plugin in anthropics/knowledge-work-plugins), the body is JSON with an `event` field that gives the event type, for example `bot_notification`, and a `payload` object that holds event-specific data such as `accountId`, `toJid` and `cmd`:

```javascript
{
  "event": "bot_notification",  // Event type
  "payload": {                   // Event-specific data
    "accountId": "...",
    "toJid": "...",
    "cmd": "...",
    // ... more fields
  }
}
```

Because the payload's contents depend on the event, read `event` first and then interpret `payload` accordingly.